**Empty environment variables on imported MCP servers**

Environment variables with empty values are expected on local MCP servers that were just imported to a new device. The user fills them in again in the config file, after quitting the app, and the same file on the old device has the values. The servers that the user added do make the move, on the condition that the organization permits them. Leaving the values out is the behavior of the export in Claude Desktop on third-party (3P).